**Mid-conversation tool changes: editing the tool set while the prefix stays cached**

Mid-conversation tool changes, in beta on the Claude API, give an application a way to add or withdraw tools between turns with the cached prompt prefix left intact. Ordinarily the `tools` list is fixed for the life of a conversation, since an edit there changes the very front of the prefix and invalidates the entire cache. The feature is enabled with the beta header `inline-tools-2026-09-15` or `mid-conversation-tool-changes-2026-07-01`, the second being the only choice on Bedrock Mantle and Vertex. Claude Sonnet 5 does not support it.